"Just reuse the values we already have," a teammate tells the developer at a music streaming startup who is extending Claude's access to playlist-analytics tools into a second cluster. The existing cluster was deployed with the Helm chart's defaults.

Reusing them would break a limit. In the Helm chart for a Claude Enterprise MCP tunnel, `gateway.replicaCount` is 2 by default, and each pod is one tunnel client. All installs of a tunnel may total at most three tunnel clients, so two clusters at the default come to four.

Before running the Helm setup for the new cluster, the developer chooses a count for each cluster. Keeping 2 in the old cluster and using 1 in the new one totals three. If the old cluster drops to 1 instead, that change must be applied there, as in any existing cluster whose count changes.